**Q: Listing every marketplace one by one in our Claude Code policy is tedious. Is there a way to match by server, or by location on disk?**

Two marketplace source types do that in the policy lists, `strictKnownMarketplaces` (allowlist) and `blockedMarketplaces` (blocklist).

A `hostPattern` source, whose field is also called `hostPattern`, applies to `github`, `git`, and `url` sources whose host matches. A `pathPattern` source, with the field `pathPattern`, applies to `file` and `directory` sources whose `path` matches. Placed in the allowlist, each allows its matches; placed in the blocklist, each blocks them.

Neither type registers a marketplace. In `extraKnownMarketplaces` both fail with `Unsupported marketplace source type`, and `claude plugin marketplace add` doesn't produce them.